**Karaoke suggestions before the next song starts**

Singers at a karaoke bar tap "suggest a song" and expect an answer in the gap between tracks. The developer has two wishes: quicker, cheaper replies, and no reasoning text on the big screen. She plans to switch reasoning off and to write a filter that scrubs whatever remains.

Her Claude model is one with thinking always on, which changes both plans. On such a model, `thinking: {"type": "disabled"}` returns a 400 `invalid_request_error` from the Claude API. The control for cost and latency is the effort level, set in `output_config.effort`. To minimize thinking, she omits the `thinking` field and sets effort to `low`:

```json
{"output_config": {"effort": "low"}}
```

Hiding the reasoning takes no setting at all, since always-on models omit the thinking text by default.